`contact_center_operation_logs:read:admin` is a Zoom classic OAuth scope whose description reads "Read permission for Operation logs". It belongs to the contact center group of scopes in the classic scopes reference that the Zoom plugin keeps in anthropics/knowledge-work-plugins. Only one API is associated with it there, List operation logs.